**Q: I've shipped mobile apps for years, and my plan is to sign on my backend and pass the Android app only temporary tokens. Does that match what the Zoom plugin recommends for the Meeting SDK?**

It does. The Android Meeting SDK environment variables reference in the Zoom plugin, from Anthropic's knowledge-work-plugins repository, has two notes on this. The first is "Generate signatures server-side only." The second is "Keep mobile client as consumer of short-lived tokens, not secret holder." Consistent with those notes, the reference describes `ZOOM_SDK_SECRET` as the server-side signing secret. Your backend creates the Meeting SDK signatures, and the Android app consumes short-lived tokens without holding secrets.